**A Claude Code cloud session opened a PR for me. How do I make Claude keep watching it from the browser?**

Turn on auto-fix, which has Claude respond to CI failures and review comments on that pull request:

1. Open the session at claude.ai/code.
2. Find the pull request in the **Changes** card.
3. Open the **⋯** menu next to the pull request's title.
4. Turn on **Auto-fix**.

The Claude GitHub App has to be installed on the repository, and the toggle is unavailable in a repository where PR Steward works on your pull requests. Check for comment-triggered automation first, since Claude's replies to review threads can set off workflows that run on `issue_comment` events.